**Q: We run on Claude Platform on AWS. I copied a curl command that hits `api.anthropic.com` with a bearer API key to get batch results. Is it the same for us?**

The path is the same, but the host and authentication differ. On Claude Platform on AWS, you call a regional `aws-external-anthropic` host, sign the request with AWS SigV4 using your AWS credentials, and include a workspace ID header:

```bash
curl https://aws-external-anthropic.$AWS_REGION.api.aws/v1/messages/batches/$MESSAGE_BATCH_ID/results \
    -H 'anthropic-version: 2026-10-21' \
    --aws-sigv4 "aws:amz:$AWS_REGION:aws-external-anthropic" \
    --user "$AWS_ACCESS_KEY_ID:$AWS_SECRET_ACCESS_KEY" \
    -H "x-amz-security-token: $AWS_SESSION_TOKEN" \
    -H "anthropic-workspace-id: $ANTHROPIC_AWS_WORKSPACE_ID"
```

The region appears twice, once in the hostname and once in the `--aws-sigv4` value. The access key ID and secret go in `--user`, the session token goes in `x-amz-security-token`, and `MESSAGE_BATCH_ID` is the ID of the Message Batch.